**Forward proxy images for the Claude Enterprise MCP tunnel stack: when they need rebuilding**

Some deployments of the MCP tunnel stack sit behind a forward proxy and use images built to include that proxy's CA certificate. The build procedure has five steps, and pinning the image digests is part of it. Only those five steps are repeated later, and three occasions call for them.

The first occasion is an upgrade. Digests that you pinned survive an upgrade unchanged, so the images must be built on the new release beforehand.

The other two occasions surround a change of the forward proxy's CA. Before the change, the file `forward-proxy-ca.crt` receives both certificates, the outgoing one and the incoming one. This overlap is the sole period in which the file contains two CAs. You build from it, pin the digests, and apply the change to the running install. Once the forward proxy has switched to its new CA, you reduce the file to the new certificate and go through build, pin and apply a second time.

| Moment | What to build with |
| --- | --- |
| Before any upgrade | The new release |
| Before the CA change | Old and new certificate together |
| After the CA change | New certificate only |

These images also alter the Helm values for a private registry. Plain copies of a release need just `repository` under `gateway.image` and `tunnel.client.image`, which keeps the chart's digests in force. Images built for a forward proxy need `digest` there as well. In both cases the pull Secret for the registry is listed under `imagePullSecrets`.